# Questions and answers: who gets Chat in Claude Desktop on 3P?

**What decides whether users have Chat?**
In Claude Desktop on third-party (3P), Unified Claude decides. It is on by default in current versions, and it merges chats and tasks into one experience. Setting `desktopHome` to `off` turns Unified Claude off, and users then have no Claude tab.

**Does `chatTabEnabled` change either outcome?**
No. With Unified Claude on, or with `desktopHome` set to `off`, Claude Desktop ignores three keys: `chatTabEnabled`, `chatAdvancedFileAnalysisEnabled` and `coworkTabEnabled`.

**When does `chatTabEnabled` count?**
It counts where `desktopHome` is unset and Unified Claude is off, a state found for example in some earlier versions of Claude Desktop. There the key makes Chat available. Its default is off.

**What happens to old conversations if an admin turns that key off?**
In that same state, the app will neither start nor continue a Chat conversation unless `chatTabEnabled` is `true`. Conversations created while the key was on are refused as well.

**Why does Claude Desktop show a validation warning for a configuration with everything off?**
While `desktopHome` is unset and Unified Claude is off, a configuration may leave `chatTabEnabled`, `coworkTabEnabled` and `isClaudeCodeForDesktopEnabled` all off. Claude Desktop responds by disregarding the `false` value of `coworkTabEnabled` and displaying the warning.